**Can I reuse `us.` model IDs in GovCloud?**

*We're moving our Claude Desktop on 3P deployment to an AWS GovCloud (US) region. I assumed `us.anthropic.claude-sonnet-5` would carry over, since GovCloud is also in the US. Is anything different?*

Two things change. First, when Claude Desktop on 3P uses Amazon Bedrock in a `us-gov-*` region, the inference-profile IDs in your **Model list** need the `us-gov.` prefix in place of `us.`. An ID copied from a `us-west-2` configuration has the wrong prefix, so update each entry.

Second, review your firewall allowlist. In GovCloud (US) regions, the hosts to allow for the app's Amazon Bedrock traffic are the FIPS endpoints.